# Code review: a draft `.claude/approvals.yml` for Claude Approvals

The draft under review:

```yaml
version: 1
mode: Observe
owner: platform
rules:
  - purpose: Every change takes two people
    paths: ["**"]
    verdict: { claude: comments, seats: 2 }
---
version: 1
```

**`mode: Observe`.** Keys and fixed values in a Claude Approvals policy file are lower case. This should read `observe`, just as a verdict uses `approves` and `comments`.

**`owner: platform`.** The top level has no `owner` key, and Approvals refuses any file containing an unknown key. Remove it.

**The `purpose` line.** Each purpose goes in double quotes, as does each `paths` pattern and each condition.

**The `---` separator.** It starts a second YAML document. Approvals refuses a policy file that is more than one document. When merging content, avoid anchors, aliases and `!!` tags, all of which get at least a warning.

**The rule itself is fine.** The pattern `"**"` matches every file. The verdict means that two people have to approve, with the author able to count as one of them, while Claude comments.

**For later edits.** Any `!` item added to this file must be quoted: double quotes when it is outside a condition, single quotes when it is inside one. An unquoted `!` item causes Approvals to refuse the file.

The corrected version:

```yaml
version: 1
mode: observe
rules:
  - purpose: "Every change takes two people"
    paths: ["**"]
    verdict: { claude: comments, seats: 2 }
```